A short summary of Claude's reasoning can hide a much larger input charge on the following turn. When that reasoning remains in the context of a Claude API conversation, the input count reflects its complete length and ignores the size of the summary. Models differ in which past reasoning they retain, and anything the API removes by stripping or dropping costs nothing. The units being retained or removed are called thinking blocks.